# Before and after: fixing small setbacks in a Claude Code session

Three additions from May 2026 let a Claude Code user handle a setback and keep working where they were.

**A session tab was closed by accident in VS Code.** Claude Code 2.1.139 (May 11, 2026) gave the VS Code extension a shortcut, Cmd/Ctrl+Shift+T, that reopened the most recently closed session tab. The setting `claudeCode.enableReopenClosedSessionShortcut` made it configurable.

**An MCP server entry in `.mcp.json` was wrong.** After 2.1.139, the user could correct the file and choose Reconnect in `/mcp`, which picked up the edits without a restart. If reconnecting failed, Claude Code showed the HTTP status and the URL.

**The early conversation took up too much context.** Version 2.1.141 (May 13, 2026) added "Summarize up to here" to the Rewind menu. The option compressed the earlier context and kept the recent turns intact, which suited a session where an hour of exploration preceded a few turns of detailed work.

A single afternoon could involve all three. A developer who closed the wrong tab in VS Code could restore it with the shortcut, fix a typo in `.mcp.json` and reconnect, and then summarize the exploration that came before the current task. The first two steps needed 2.1.139, and the last needed 2.1.141.